**Owner, Primary Owner, and Admin: roles required to switch an identity provider**

The Owner and Primary Owner roles on Claude Team or Enterprise plans qualify a person to migrate the organization from one identity provider (IdP) to another. On Claude Console, the Admin role is the one required. Confirming the role is part of preparing for the switch, which applies to organizations that already have single sign-on (SSO) configured. Where a parent organization is enrolled in Centralized Management, parent Owners and Admins manage identity providers at admin.claude.com instead.